**Missing "Learn my writing style" button**

An Outlook user who cannot find "Learn my writing style" may be working without an identity the add-in can use: no Claude account sign-in, and no Entra ID identity readable by Office. Learning from sent mail is then off, and any guide produced by an earlier version is not sent. The user can still describe a style by typing it in the Writing style field. Claude for Outlook, part of Claude for M365, behaves this way because its writing style guide cannot fall back to a per-installation identifier as chat history can.